**We keep each customer's files separate, but our security product shares one retrieval index and cache across tenants. Good enough for the Cyber Defender Program?**

Separating files alone falls short. For Constrained Offerings, the Anthropic Cyber Defender Program Requirements (version 1.0, effective November 16, 2026) require tenant isolation: each Approved End Customer's Inputs, Outputs, files, artifacts and model context must be logically isolated from every other customer's. Model context includes any session, memory, cache, retrieval index, and tool or agent state used with a Program Model.

The test is the outcome. No customer's data or activity may reach a Program Model invocation made for another customer, or affect any Output or deliverable provided to another customer. Your index and cache need logical isolation per customer that meets that standard.